**Q: Nice surprise: we use Claude Platform on AWS and the Console says "Custom tier". So we have no monthly spend cap?**

That label doesn't tell you so. On Claude Platform on AWS, and also on Claude Models on Google Cloud (Anthropic managed), the Claude Console shows **Custom tier** for every organization, whatever usage tier it is really on.

The standard monthly spend caps still apply on both platforms: $500 USD for Start, $1,000 USD for Build and $200,000 USD for Scale. Each cap is the most an organization can spend on the API per calendar month. Some details work differently on these platforms, including how spend is counted and how to raise the cap, so follow the spend limit guidance written for your specific platform.